To save typing, a developer of a comic-lettering proofreader put his local agent server's address and key in his shell profile, so every new terminal has them. He is about to bring the containers up again from one of those terminals.

Doing that would misdirect the server. With self-hosted Claude Managed Agents on Docker Compose, running `docker compose up` in a terminal whose `ANTHROPIC_BASE_URL` and `ANTHROPIC_API_KEY` point at the self-hosted server makes Compose pass those values in. The server then calls itself instead of the Claude API.

A prefix that unsets three variables for a single command keeps the shell's values away from the server:

```bash
env -u ANTHROPIC_BASE_URL -u ANTHROPIC_API_KEY -u ANTHROPIC_AUTH_TOKEN \
  docker compose up --build -d
```

He puts the prefix on each `docker compose` command. The other approach is two terminals: one with the variables for the `ant` CLI, and one without them for Compose.